`onLiveTranscriptionMsgInfoReceived(ILiveTranscriptionMessageInfo* info)` is the callback that delivers live transcription text in the Zoom Video SDK for Linux. Its `info` argument exposes `getSpeakerName()` and `getMessageContent()`. A companion callback, `onLiveTranscriptionStatus`, reports status changes as `ZoomVideoSDKLiveTranscription_Status_Start` or `_Stop`. The Zoom plugin's video-sdk/linux skill (anthropics/knowledge-work-plugins) prints each message with the name of its speaker.

```cpp
virtual void onLiveTranscriptionMsgInfoReceived(ILiveTranscriptionMessageInfo* info) override {
    const char* speaker = info->getSpeakerName();
    const char* content = info->getMessageContent();
    printf("[%s]: %s\n", speaker, content);
}

virtual void onLiveTranscriptionStatus(ZoomVideoSDKLiveTranscriptionStatus status) override {
    // ZoomVideoSDKLiveTranscription_Status_Start or _Stop
}
```